**The built-in browser in Claude Desktop**

The built-in browser is a web browser that comes with Claude Desktop. It lets you hand the web part of a task to Claude without giving up your own tabs. It opens beside the conversation, where you can watch Claude visit pages, click, and fill in forms. Any account you sign in to inside the built-in browser stays available for future tasks, so choose those sign-ins with care.